For its internal ledger, a real-estate photo-captioning service wants the closing cost of every agent job that ran out of allowance. The developer's TypeScript loop looks only at status events, so the figure never gets saved.

Claude Managed Agents puts the number on the stream. When a session hits its spend cap, it pauses with a `session.status_idle` event whose `stop_reason.type` is `budget_reached`, and a `session.usage` event carrying the final cost comes immediately before that idle. Since the usage event arrives first, remember it as it passes:

```ts
let lastUsage
for await (const event of stream) {
  if (event.type === 'session.usage') lastUsage = event
  if (event.type === 'session.status_terminated') break
  if (event.type === 'session.status_idle') {
    if (event.stop_reason.type === 'requires_action') continue
    if (event.stop_reason.type === 'budget_reached') saveToLedger(lastUsage)
    break
  }
}
```

`saveToLedger` is the service's own function. The session stays paused unless its `budget` is changed or removed.